Usage across all the organizations in a Claude for Government tenant became visible in one place with release 2026.12.02.1. That release gave the tenant portal a beta view that also reported estimated spend on self-managed seat tiers, added up totals for whichever organizations were selected, and offered CSV downloads. The view is the **Analytics** page. A follow-up change in release 2026.12.04.1 set its range to the most recent 30 days of usage for anyone who opens it from the menu.